For a week, the developer of a homeowners' association helper has been diffing request logs by hand. The helper sends the same bylaws with every question, and prompt caching doesn't seem to behave as expected.

Cache diagnostics on the first-party Claude API are meant for this kind of investigation. The feature is generally available, so there is no beta header to look up or send. It is also opt-in: a request has to include the `diagnostics` object, and the developer adds it to the calls under investigation.

Availability elsewhere is narrower. Amazon Bedrock and Google Cloud Vertex AI don't support cache diagnostics. Claude Platform on AWS and Microsoft Foundry are unconfirmed, since the docs page lists neither, so a copy of the helper on either platform needs a test before it relies on them.